`stop_reason` is the field on a Claude API response that reports why generation ended, and with structured outputs it decides whether the output is safe to parse. JSON output should be parsed only when the value is `end_turn`. The input of a strict tool (one defined with `strict: true`) should be parsed only when the value is `tool_use`. Any other value means the output might not match the schema.

```python
# Python SDK
if response.stop_reason == "end_turn":
    texts = [block.text for block in response.content if block.type == "text"]
    data = json.loads(texts[-1])
else:
    print(f"No usable output: {response.stop_reason}")
```